**Launching a Managed Agents worker from your own code**

Starting the worker from code you wrote adds an obligation for sessions that attach memory stores. In a self-hosted environment for Claude Managed Agents, a Claude API beta, the worker claims a work item and then mounts the stores attached to its session. Your launcher has to hand one value along to the worker it starts for those stores to be used. That value is the work item's secret.